Two Claude Compliance API endpoints retrieve the content of a project's attachments, one for each attachment kind:

```
GET /v1/compliance/apps/chats/files/{claude_file_id}/content
GET /v1/compliance/apps/projects/documents/{claude_proj_doc_id}
```

The first downloads the raw binary content of an attached file. The second fetches the text content of an attached project document. The IDs of a project's attached files and project documents are returned by List project attachments, `GET /v1/compliance/apps/projects/{project_id}/attachments`.